Rafael is testing a desktop agent on spreadsheets with tiny print and goes hunting for the switch that turns on magnification. A teammate on another project wants the opposite and is looking for a way to turn it off.

With the computer toolset in the Claude Messages API (`computer_toolset_20260801`), Rafael has nothing to switch on. Every member of the toolset, meaning every part of the computer tool family, is enabled by default, and zoom is included. The control for it is `configs.zoom.enabled`, so his teammate's `tools` entry would read:

```json
{"type": "computer_toolset_20260801", "configs": {"zoom": {"enabled": false}}}
```

Disabling zoom this way removes it from the schema served to the model, and all other members stay on because their keys are absent. The single-tool option `enable_zoom` is not a field of the toolset entry.